`user_profile_id` is a variable in the Terraform file for a Claude Enterprise Frontier Safeguards (EFS) Amazon S3 bucket. It defaults to an empty string, and a non-empty value starts with `uprof_`. Pass it on every apply when the bucket serves one customer of a company that offers Claude to its own customers:

```bash
-var "user_profile_id=<your user profile ID, which that company has>"
```

With a value, the IAM roles accept only the calls Anthropic makes for that customer. Empty, they accept calls for the whole organization, possibly including the company's other customers.